**A new division is joining our Claude for Government deployment. Where do I create an organization for them, and can I see the ones we already have?**

Both tasks are on the **Organizations** page of the tenant admin portal, which only tenant administrators can open. The page lists every organization in your tenant, so you can check what exists before adding anything, and it is where you create new organizations. It has a third use as well: from there you can open any organization's admin view, the place where that organization's own owners manage its users, seats, and settings. For the new division, that means you can create its organization and open its admin view from the same page.